Luc, a new hire at an architecture practice, clicks the Claude tile in his company's app dashboard, logs in successfully, and then lands on a page reading "Access managed by your organization".

The cause is a setting in split domains, the beta that lets a domain use several identity providers (SSO applications), for parent organizations enrolled in centralized management on Enterprise plans and Claude Platform. This provider is set to "Only people in its SCIM directory", and its synced directory doesn't list Luc.

Unlisted people don't see such a provider when they enter their email address on the Claude sign-in page. Two routes still lead to it: its tile in the identity provider's app dashboard, and Claude Desktop's one-click sign-in. On both, the refusal comes after signing in, on the page Luc saw. To use this provider, he needs the directory to list him as active.